**Picking a first project for Claude's computer use tool. Option A is overnight UI tests, option B is a helper that has to click faster than our staff. Which is realistic?**

Option A. Latency is a stated limitation of the computer use tool, the Claude API feature that lets Claude take screenshots and operate a mouse and keyboard in an environment you run. It might be too slow compared with a person performing the same actions directly, which undercuts a project whose value is outpacing staff. The tool best fits work where speed isn't critical, and automated software testing is one example, as is gathering information in the background. Whichever job you choose, run it in a trusted environment.